**Building a settings dropdown for effort**

*Our admin panel will let operators pick an effort level for Claude calls made from our .NET service. I remember it being just low, medium and high. Are three options enough?*

Add a fourth. The Claude C# SDK's `Effort` enum has four values: `Effort.Low`, `Effort.Medium`, `Effort.High` and `Effort.Max`, so a three-item list would leave out `Max`. The selected value goes into `OutputConfig`, which is where effort is nested on the request parameters.

If the dropdown exists to trade cost against quality, pair it with adaptive thinking. Setting `Thinking` to a `ThinkingConfigAdaptive` alongside the effort level is the combination that gives cost-quality control:

```csharp
Thinking = new ThinkingConfigAdaptive(),
OutputConfig = new OutputConfig { Effort = Effort.Medium },
```